`commonroom_query_analytics` returns small tables totalled on the server, and the Common Room plugin's manager-report skill explains how to read them. A missing row for a rep, week or segment means 0. Rows grouped by `team` reflect each rep's own team, so sub-teams appear separately and should be rolled up if the manager thinks of them as one team. When a call returns a 400 error, the message names the allowed combination, and Claude is told to fix the query and retry once.